**Error catalogue: three failures in Ruby code that calls Claude**

Each entry starts from the error that a developer using the `anthropic` gem sees.

**NoMethodError on `.text`**

```ruby
message.content.each { |block| puts block.text }
```

This loop assumes that every element of `message.content` holds text. The array is polymorphic: ThinkingBlock and ToolUseBlock entries, among others, can sit beside TextBlock entries, and `.text` exists only on a TextBlock. Check the kind of block first:

```ruby
message.content.each do |block|
  puts block.text if block.type == :text
end
```

**400 from Claude Opus 5 with thinking disabled**

Look at two settings together, `thinking` and `output_config.effort`. On Claude Opus 5, `thinking: { type: "disabled" }` is allowed up to and including effort `high`. Raising effort to `xhigh` or `max` while keeping `disabled` triggers the 400. Lower the effort or stop disabling thinking.

**401 after a period of working calls**

This applies to clients that authenticate through an `ant auth login` sign-in, through at least gem 2.22.0. Renewal is something the gem does not do, so requests fail after the `expires` time reported by `ant auth status`. The sign-in has not gone bad, and replacing it with an API key is not the answer. Try the remedies in order:

- `ant models list` renews the sign-in. In Claude Code with the Bash sandbox on, the user types `! ant models list` at the prompt.
- `ant auth login` signs in again when the renewal command fails.
- A 401 that survives both points to a possible folder mismatch between the `ant` CLI and the gem, so inspect `XDG_CONFIG_HOME`.